Moving a project from `0.x` to v1 of the Anthropic Python SDK can involve edits in several places, for example `httpx` imports and removed request parameters. Developers who work with Claude Code get through these fastest by handing the edits over to it and checking the diff afterwards. The command to run in the project is:

```
/claude-api upgrade python
```